**Test plan: async tool handling in a Claude API agent**

These tests cover an agent whose data imports run as async tool calls, meaning that a call first gets a running result and further `tool_result` blocks arrive later.

**T1. Resume after an interruption.** Cancel mid-import or shut the process down, then load the saved conversation. Assert that the call's latest result is either the real outcome or a `failed` result. The API won't flag the omission, as it never requires a call to end, but a conversation resent with `running` as the latest status might leave Claude waiting for a result that never arrives.

**T2. The import really halts.** After cancellation, assert that the worker has exited. Writing `failed` informs Claude and has no effect on the job.

**T3. No needless request.** When the agent abandons the conversation, assert zero API requests, because the stored result takes effect on the next send. When only one import is ended and the conversation continues, assert that its result is in the next request. A last response with an unanswered server tool call or MCP connector call needs its own test against the rules for requests with server tools.

**T4. Edits after a dropped response.** Leave an empty Claude response out of `messages`, then deliver a new result. A progress update in the last `user` message must become one block with both outputs and the newer `status`. A first running result must give way to a final result alone, with the job ID kept.

**T5. Message threads.** Repeat T4 on a message thread, where later requests can't alter earlier messages. Assert that the agent edits its own copy and replays the conversation in a new thread.